HTTP verb methods such as `client.get` and `client.post` are available directly on the client object of the Anthropic Python SDK. They send requests to endpoints for which the SDK has no typed method. The SDK's types cover the documented Claude API, and these methods handle the undocumented remainder. Options configured on the client are respected on such calls, so a retry setting like `max_retries` applies to them too.